**Reference: how a TRES Finance rollup rule selects sub-transactions**

The tres-rollup-review skill in the TRES Finance plugin for Claude Code sets out the selection logic of a rollup rule, mirroring the engine's `query_sub_transactions`. A sub-transaction is claimed only if it matches all of the rule's conditions: the wallet (`belongsTo_In: [internal_account_id]`), the asset key (`asset_In: [asset_id]`), the `platform`, and the direction given by `balance_factor`. Sub-transactions that are already rolled up (`excludeRollups`) or are derived, locked or synced are left out.

Direction is signed: `balance_factor = -1` is OUTFLOW and `+1` is INFLOW. The skill warns that reversing them turns every direction check backwards.

The `fees` setting has three values. `EXCLUDE` drops GAS/FEE sub-transactions, `ONLY` keeps nothing but GAS/FEE, and `INCLUDE` keeps all.

A rule may be narrowed further with `method_ids`, `min_amount`/`max_amount`, `subtx_type`, `sender_identifier`/`recipient_identifier` and `original_sender_prefix`/`original_recipient_prefix`.

The skill lists these verified `subTransaction` filter names:

| Intent | Filter |
|---|---|
| Wallet | `belongsTo_In: [ID]` |
| Asset by key | `asset_In: [ID]` |
| Direction | `balanceFactor: Float` (-1 / 1) |
| Amount bounds | `amount_Gte` / `amount_Lte` |
| Counterparty | `sender_Identifier_In: [String]` / `recipient_Identifier_In: [String]` |
| Method id | `tx_MethodId: String` (single) / `tx_Classification_MethodId_In: [String]` |
| Sub-transaction type | `type: String` / `type_In: [String]` |
| Skip rolled-up | `excludeRollups: true` |
| Skip gas/fee | `excludeGasFees: true` |
| Dates | `timestamp_Gte` / `timestamp_Lte` (DateTime) |